Acceptable variance thresholds are limits on how far agent behavior may vary, and Anthropic's "Zero Trust for AI Agents" guide recommends defining them and flagging deviations for review. The guide's reasoning is that continuous behavioral monitoring catches subtle compromises that evade rule-based detection. It gives two examples of such compromises: gradual drift caused by memory poisoning, and slow-acting supply chain attacks.